A restaurant franchisor runs each regional business as a child organization under one parent. Its developer wants to see only the Claude spend labeled with the cost code for menu design, across all regions, in a single call made with the parent's key. The call returns `400`.

Those labels are project tags, and this request is not allowed in the Usage and Cost Analytics API, where reports by project and project tag are in beta under the header `analytics-usage-cost-2026-08-24`. A parent organization's key can neither group nor filter by project tag. Changing the filter into a grouping would therefore fail the same way.

The fix is to change credentials. The developer sends the tag request with each child organization's own Analytics API key instead of the parent's key.